**`forceLoginOrgUUID` with a single Console organization ID**

`forceLoginOrgUUID`, set to one Claude Console organization ID, makes Claude Code pre-select that organization on the Console sign-in page. The ID is shown at platform.claude.com/settings/organization. Don't rely on the setting to restrict the organization for Console logins: at startup, Claude Code doesn't check which organization a saved Console credential belongs to, and a developer already logged in to Console remains logged in after `forceLoginMethod` or `forceLoginOrgUUID` is deployed. A saved Console API key can still be blocked, either on a machine that also requires the gateway sign-in or in a session that selects a cloud provider.